A subtitle translation service cut its Claude API prompts at 10:20 today. By evening the developer is comparing yesterday's daily total from one report with a partial slice of today from another, and the difference looks implausibly large.

A valid before/after read of Claude usage and cost reports follows four rules. Both sides come from the same API. Both use the same bucket width. Both ends fall on bucket boundaries. `ending_at` is at or before a `data_refreshed_at` value already seen.

For a same-day comparison, the choice depends on the unit. A Console organization can compare tokens through `usage_report/messages`, with hourly buckets on both sides, for example whole hours before 10:00 against whole hours after 11:00. Today's dollars are in no legacy report; they come from `/analytics/cost` once its `data_refreshed_at` covers both sides. The read is meaningful only where the traffic is attributable.